**The API won't catch a wrongly assigned charge**

Suppose your back end does work for one customer and marks the request for Acme's Claude organization to pay. The Claude API can't detect the mistake, so preventing it is your job. Acme may be billed only for Claude usage that Acme and its users cause in your product, never for your tests, your evaluations, or another customer's work. That rule governs Linked billing, a Claude Platform OAuth feature in beta, whose Linked Billing Beta Terms you accept when creating the app.